# Typing, waiting and zooming with the browser toolset in the Claude beta Messages API

The Claude beta Messages API defines a browser toolset, a group of member tools that act on a browser tab. Each member has its own input type, which lists the fields that a call to that tool carries. Three of these inputs cover text entry, pausing and close inspection.

`BetaBrowserTypeInput` belongs to the `type` tool, which types a literal string wherever the focus currently is. The characters go in `text`, a required string.

`BetaBrowserWaitInput` belongs to the `wait` tool, which pauses for a stated length of time. Its required `duration` is measured in seconds and must fall between 0 and 30, so one call pauses for half a minute at most.

`BetaBrowserZoomInput` belongs to the `zoom` tool, which returns a screenshot cropped to one region of the viewport and scaled up so that it can be examined closely. It is useful for small icons, buttons or text.

All three inputs share one optional field, `tab_id`, which is a string or null and names the tab to act on. A call that leaves `tab_id` out acts on the active tab. The two inputs below omit it. The first is for `type` and the second is for `wait`.

```json
{ "text": "weekly schedule" }
```

```json
{ "duration": 5 }
```